A freight-brokerage dashboard runs its code-maintenance assistant in two modes: during the day an engineer watches it, and overnight it works alone. The developer wants some actions to stop for a human decision and wonders what the overnight job should do when that happens.

The `auto` permission policy in Claude Managed Agents (beta, Java SDK 2.63.0 or later) produces exactly these stops. Under it, a tool call can pause until someone approves it, and the answer comes from the application's own code: the loop that streams the session's events.

During the day, that loop can carry the engineer's decision back. For the overnight run, with nobody watching, it should answer `deny`. Answering `allow` to every paused call is never acceptable in either mode, even if it looks like a convenient way to keep the night job moving.